**Questions and Answers: Raw Video In and Out with the Zoom Video SDK on Linux**

**Where does this guidance come from?**
It comes from the SDK architecture guide in the Zoom plugin, a partner-built Claude plugin for planning, building and debugging Zoom integrations in Anthropic's knowledge-work-plugins GitHub repository. That guide holds that any Video SDK feature can be built by getting a singleton or helper, implementing a delegate (a class of callbacks), and then subscribing and using it.

**Which interface handles incoming frames?**
Raw video and share data go to an implementation of `IZoomVideoSDKRawDataPipeDelegate`. YUV420 frames are passed to `onRawDataFrameReceived(YUVRawDataI420* data)`.

**What can be read from a received frame?**
A `YUVRawDataI420` object reports its width with `GetStreamWidth()` and its height with `GetStreamHeight()`. Its three buffers are `char*` values, returned by `GetYBuffer()`, `GetUBuffer()` and `GetVBuffer()`.

**Which interface handles outgoing custom video?**
A virtual video source implements `IZoomVideoSDKVideoSource`:

```cpp
class VirtualVideo : public IZoomVideoSDKVideoSource {
public:
    virtual void onInitialize(IZoomVideoSDKVideoSender* sender,
                             IVideoSDKVector<VideoSourceCapability>* caps,
                             VideoSourceCapability& suggest) override {
        video_sender_ = sender;  // Store for sending
    }
    virtual void onStartSend() override { /* Start sending video frames */ }
    virtual void onStopSend() override { /* Stop sending */ }
    virtual void onPropertyChange(...) override { /* Resolution changed */ }
    virtual void onUninitialized() override { video_sender_ = nullptr; }
private:
    IZoomVideoSDKVideoSender* video_sender_ = nullptr;
};
```

**What does `onInitialize` provide?**
Three arguments arrive: the sender, which the class stores, a vector of `VideoSourceCapability` values, and a suggested capability.

**When are frames sent, and when is the sender cleared?**
Sending begins with `onStartSend()` and ends with `onStopSend()`. The stored pointer is reset to `nullptr` in `onUninitialized()`.

**How are changes signaled in each direction?**
For outgoing video, `onPropertyChange` indicates that the resolution changed. For incoming video, `onRawDataStatusChanged(RawDataStatus status)` indicates that video turned on or off.